Mei, a first-year PhD student in neuroscience, has never submitted a paper and doesn't know what journals typically say about AI. Clicking through publisher websites one at a time has gotten her nowhere.

The Claude Academy course AI Fluency for Scientists (beta) starts its disclosure exercise, lesson 21, with a quick survey. In the course chat, she asks Claude:

```
What are three journals in my field that have published AI policies? Link me to their policies, and give me an overview of what the policy is for each.
```

The prompt asks for links as well as overviews, so Mei can open each policy herself. Journals' rules differ and change, so this survey is a first look. The next step is to pick one journal she'd like to submit to and examine its policy closely.